A controller named Samir is deciding whether his team should use Claude for questions about purchasing paperwork, and he wants the exact names of the lookups on offer for documents and transactions. The Claude Marketplace listing for the Zip plugin, which connects Claude to a user's account in the Zip procurement platform, names its tools.

Among them are `get_agreement`, `get_invoice`, `get_credit_memo` and `get_change_order`, along with `get_item_receipt` and `get_product`. On the payment side, the list has `get_payout`, `get_cash_back` and `get_payment_terms`. Two tools concern attachments: `get_attachment` and `get_attachment_download_url`. Samir can compare these names with the records his team handles each week. His staff would ask their questions in plain language, and the plugin uses each person's own data and Zip permissions.